**Where do failures surface with Claude's browser tool: in my HTTP response handling, or inside the conversation?**

Both, depending on what failed. The browser use tool (`browser_toolset_20260801`) on the Claude API is a client toolset, so your application's executor, the code that drives your browser, runs each action. When an action such as a navigation or click fails, the executor sends a `tool_result` with `is_error: true`, and the conversation continues. A supported model such as `claude-opus-5-5` reads that text and adapts.

The second kind is a malformed request, such as a bad toolset entry or a badly shaped result block. The API rejects it with an `invalid_request_error` before Claude runs, so the model never sees the problem. You correct those in your own code and send the request again.